Shopify `get-shop-info` and Square's merchant record are the fallback locale records in the `smb-onboard` skill of Anthropic's Small Business plugin. When no accounting ledger is connected but a storefront or point-of-sale connector is, Claude reads whichever one is connected: `get-shop-info` for country and currency, or the Square record via `make_api_request` for `country` and `currency`. Neither holds a financial year end, so Claude asks only "When does your financial year end?" and does not re-ask country or currency.